Sorting salon accounts into queues has produced messy code at an appointment-booking startup. The function walks through each account's list of Anthropic limits and counts types to decide how serious things are.

A Claude Platform user profile, the record for one end customer, already supplies that summary in `enforcement_status`. It condenses the open enforcement actions (restrictions and bans) into one of three values:

* `unrestricted`: the profile shows no open action.
* `restricted`: one or more actions are open, and none is a ban.
* `banned`: a ban is open.

A salon with both a restriction and a ban therefore reads `banned`. The startup can branch on this field and drop its counting. The branch needs a fallback, since Anthropic can add values. Also, `unrestricted` doesn't guarantee service: Anthropic can refuse a request for a reason these fields don't show.